Raj, a sales representative, asks Claude in a one-to-one chat which of the team's deals are stalled. The reply is vague, even though Claude gives detailed answers on the same subject in the sales team's channel.

The cause is how Claude Tag separates a direct message (DM) from channels. A channel's connections stay with that channel. Systems connected to a team channel, such as the CRM or the tracker, are not available in a DM, so questions about them get thinner answers there. In the DM, Claude works from Raj's own connectors, what he pastes or attaches, and public channels he names for search. The separation also runs the other way: his DM is not visible to any channel.

Raj should ask about the deals in the team channel that has the CRM connected, and keep the DM for work on his own data.